Three similar-looking strings stall a developer who is adding live web lookups to a wine-pairing chatbot. He can't tell whether two of them are dead ends.

All three are versions of the web search tool, a server tool that runs on Anthropic's infrastructure, and none needs a beta header:

- `web_search_20250305` is the earliest listed version.
- `web_search_20260209` adds dynamic content filtering.
- `web_search_20260318` adds response-inclusion control.

These versions are capability-keyed, which means new and old are both current. The deciding question is whether the chatbot needs what a later version added. If plain searching is enough, `web_search_20250305` remains a valid choice. If he wants dynamic content filtering, `web_search_20260209` is the version that introduced it. Supported models vary by tool version, so he should confirm that his model accepts the `type` he puts in `tools`.